**List Work Items refuses my organization API key**

*Odd one. The same org key that reads queue stats for our self-hosted Claude Managed Agents environment gets rejected when I try to list work items. Did I misconfigure something?*

Your setup is fine, because the two endpoints have different rules in this beta feature. The queue statistics and stop endpoints accept either the organization API key or the environment key. List Work Items rejects the organization API key.

Call it with the environment key, sent as a bearer token:

```
Authorization: Bearer $ANTHROPIC_ENVIRONMENT_KEY
```

List Work Items is how you find a work item's ID, which you need for `POST /v1/environments/{environment_id}/work/{work_id}/stop`. Looking up an item and then stopping it from your tooling thus involves the environment key for the lookup and, as recommended, the organization API key for the stop.